**One-at-a-time tagging: what it reveals and what it changes**

Sending tags one at a time is the way to learn which tag caused an error from the Claude Admin API's project tags endpoints (beta). It's needed because codes in `error.details.error_code`, such as `invalid_tag_value`, state the kind of problem but not the tag behind it. The technique has a side effect: every request that the API accepts takes effect. A project can therefore be left holding only some of the intended tags.